Jonas, a freelance data analyst, notices that some of his Claude Code plugins keep themselves current while others fall behind until he updates them by hand. He has never changed a setting for any of them.

Each marketplace, meaning a catalog that plugins are installed from, has its own auto-update default in Claude Code:

* On for Anthropic's official marketplaces, such as `claude-plugins-official`
* On for marketplaces added from claude.ai
* Off for `knowledge-work-plugins` and `first-party-plugins`
* Off for most other marketplaces

Jonas's lagging plugins come from `knowledge-work-plugins`, so they are behaving as designed. To change that, he runs `/plugin`, opens **Marketplaces**, and turns on the auto-update toggle for that marketplace. The default applies only when `autoUpdate` is set neither on the marketplace's `extraKnownMarketplaces` entry in a settings file nor on its `known_marketplaces.json` entry.